Searching Airbnb stays and generating packing lists are among the tasks Claude can take on through a travel plugin whose tool list has the names assistant_airbnb_search_user, assistant_airbnb_search_trip and generate_packing_list. The same list carries get_travel_stats, get_day_of_travel_brief, diagnose_failed_import, audit_travel_documents, batch_segment_create, affiliate_program_catalog, fetch and discover. The plugin is Tineo, found in the Claude marketplace and usable with a Tineo account.